A music mastering startup hasn't picked a cloud yet. Its assistant should discuss a mix with artists while a multi-minute render finishes, and the founders want the widest choice of models.

Async tools on the Messages API fit: the application marks the render call with a `tool_result` block whose `status` is `"running"` and sends the finished result later. The longest model list has 14 entries. The Claude API, Claude Models on Google Cloud (Anthropic managed), Claude Models on Google Cloud (Google managed), and Microsoft Foundry (hosted on Anthropic) all share it:

- Claude Fable 5.2, 5.1 and 5
- Claude Mythos 5.2, 5.1 and 5
- Claude Opus 5.6, 5.5, 5 and 4.8
- Claude Sonnet 5.6, 5.5 and 5
- Claude Haiku 5.5

Amazon Bedrock, Amazon Bedrock (bedrock-runtime), Claude Platform on AWS, and Microsoft Foundry (hosted on Azure) each list fewer models.